Filings, data feeds, and analyst inputs can be turned into a financial model and used to keep that model maintained. For this work, Anthropic's set of ten pre-built agent reference architectures for financial services includes a template named Model builder. It sits under research and client coverage, and it packages the skills, tools, and data connections that Claude needs for the modeling workflow.